The XLSX workbook made by the `tres-export-3rd-party-contacts` skill (TRES Finance plugin for Claude Code) has two tabs. "Contacts" is the import-ready sheet: it matches the TRES contacts template, and the user fills in names and tags there before importing the sheet back into TRES. "Address details" holds enrichment data for each address, namely its network, transaction counts and fiat volumes, which help the user identify who the address belongs to.